**Q: I've clicked all around my Zoom app's settings and can't find the Bot JID or the Secret Token anywhere. What am I missing?**

Each one is missing because a feature is still turned off, according to the troubleshooting table in the Zoom plugin's Team Chat setup guide (anthropics/knowledge-work-plugins repository).

The Bot JID, a chatbot credential in the format `v1abc123xyz@xmpp.zoom.us`, is not visible when the Chatbot feature isn't enabled. Go to the **Features** tab and toggle **Chatbot** ON. It then appears under Bot Credentials.

The Secret Token, which verifies webhook signatures, can't be found when Team Chat Subscription isn't enabled. Turn that on in **Features → Surface**, then look under Features → Team Chat Subscriptions. Both credentials are required only for the Chatbot API.